One query can require several rounds of tool calls, so the Rust Model Context Protocol (MCP) tutorial client repeats its cycle until a Claude response contains no request for a tool. It sorts response blocks by type: `text` feeds the answer, `tool_use` goes on the execution list, and anything else is passed over. An empty execution list ends the query, and the collected text is returned joined by newlines. The number of rounds is bounded by the constant `MAX_TOOL_TURNS`, as in `for _ in 0..MAX_TOOL_TURNS`.

```rust
if tool_uses.is_empty() {
    return Ok(final_text.join("\n"));
}
```